# Packing list: what each kind of fresh create request should contain

Sooner or later an application that uses message threads on the Claude Messages API (beta header `message-threads-2026-08-12`) has to abandon a thread, the short-lived server-side copy of its conversation, and send `"thread": {"type": "create"}` again. Each such request needs `system` and `tools` as on the first call. The contents of `messages` depend on why the old thread ended, and they come from the application's own copy.

**A resume after `pause_turn` returned 404**
- Bring: the entire conversation, with the paused response included.

**The response had `stop_reason: "refusal"`**
- Bring: the conversation, with the turn that led to the refusal reworded if you still want to ask it.
- Leave behind: that turn in its original form.

**The response had `stop_reason: "schema_enforcement_failed"`** (a loop with a schema or strict tools)
- Bring: the history as it stood before the failure.
- Leave behind: the response whose output never matched.

**A server-side fallback model replied and you want to keep using it** (Claude API)
- Bring: `model` set to the model found in the `fallback_message` entry of the response's `usage.iterations`.
- Leave behind: the `fallbacks` field.

**The conversation has grown too long**
- Bring: a summary that your code wrote, sent as a normal message.
- Leave behind: the turns that the summary replaces. Starting over is the way to shed them, since an append-only thread won't let a summary take their place.

After any of these, later requests continue from the new response's `id` and omit `system` and `tools`. Including either one in a continue request, even as `null`, is a 400.